**`rbac_group_order` and deleted groups**

`rbac_group_order` in the Claude Code Managed Settings API keeps the settings of an RBAC Group after that group has been deleted. Those settings match no member. A deleted group is one that is no longer among the organization's RBAC Groups, and its summary shows an `rbac_group_status` whose `type` is `deleted`. The API is in beta, and only Claude Enterprise organizations can use it.